**Q: Which Claude Code skills does the Skyline lead developer use most?**

Brendan MacLean, principal developer of Skyline at the University of Washington's MacCoss Lab, counts three among his most-used skills: a skyline-development skill, a version-control skill and a debugging skill. Skills are an open format for giving agents capabilities and expertise, and MacLean uses them to hold domain knowledge that any Claude instance can load when working on Skyline, an open source protein analysis program with 700,000+ lines of C#. The three cover project orientation, commit and pull request conventions, and finding the root cause of a problem before fixing it.